When checking which requests the retention and HIPAA status of mid-conversation system messages refers to, look at two things: the path the request goes to and the roles inside its `messages` array. The feature, available on select Claude models, lets a developer insert a system instruction after a conversation has begun. Its terms (eligible for HIPAA, and eligible for zero data retention subject to Covered Model restrictions) list a single applicable endpoint, which is `/v1/messages` with `role: "system"` messages.